**Does updating my org's IP allowlist through the Claude API add to the list or overwrite it?**

I want to add one office range. If I POST just that range, do the old ones stay?

**Answer:** They don't. The Claude API's Replace IP Allowlist endpoint, `POST /v1/organizations/ip_allowlist` (in beta, for Claude Enterprise and Claude Console organizations), swaps the organization's whole list of IP ranges for the one you send, in a single atomic write. Any range missing from your request is removed, so sending only the office range would drop everything else. Read the current list, add the office range to it, and submit the full result. The call changes the list's contents only: enforcement stays on or off exactly as it was.